# Troubleshooting MCP App Widgets by Symptom

MCP apps are MCP servers that also serve widgets, interactive components that run in an iframe in the chat. These diagnoses follow version 0.1.0 of the `build-mcp-app` skill in Anthropic's `mcp-server-dev` plugin.

**The widget is a blank rectangle and the main console shows no error.** Suspect the iframe's content security policy (CSP). The skill calls CSP violations the #1 reason widgets silently fail. Open the iframe's own devtools console to debug them.

**Edits to widget HTML do not appear in Claude Desktop.** Desktop caches UI resources aggressively. Quit fully (⌘Q or Alt+F4, not window-close) and relaunch to force a cold resource re-fetch.

**A local HTTP server needs to reach Claude Desktop with widgets working.** According to the skill, current builds have no native `"type": "http"` and still require `command` and `args` under `mcpServers`. Wrap the server with `mcp-remote`, and force `http-only` so the SSE probe doesn't swallow widget-capability negotiation:

```json
"command": "npx",
"args": ["-y", "mcp-remote", "http://localhost:3000/mcp",
         "--allow-http", "--transport", "http-only"]
```

**Images vanish in dark mode.** Disable `mix-blend-mode: multiply` when the theme is dark.

**The widget ignores the host theme.** Read `app.getHostContext()?.theme` after `connect()`, where `app` is the widget's instance of the `App` class, and use `app.onhostcontextchanged` for live updates. Toggle a `.dark` class on `<html>`, hold colors in CSS custom properties with a `:root.dark {}` override block, and set `color-scheme`.

**Claude guesses an ID instead of opening the picker.** Check the tool description. The skill says Claude sees only the description when deciding what to call, so it must mention the widget with wording such as "Opens an interactive picker".